# How to Lay Out a TypeScript MCP Server for SDK v2

These steps follow the mcp-builder skill's guide `skills/mcp-builder/reference/node_mcp_server_v2.md` in the anthropics/skills repository, which covers v2 of the MCP TypeScript SDK (`@modelcontextprotocol/server`).

**Step 1: Configure the compiler.** The recommended `tsconfig.json` compiles `src` into `dist`, targeting ES2022 with Node16 modules and strict checking:

```json
{
  "compilerOptions": {
    "target": "ES2022",
    "module": "Node16",
    "moduleResolution": "Node16",
    "lib": ["ES2022"],
    "outDir": "./dist",
    "rootDir": "./src",
    "strict": true,
    "esModuleInterop": true,
    "skipLibCheck": true,
    "forceConsistentCasingInFileNames": true,
    "declaration": true,
    "sourceMap": true
  },
  "include": ["src/**/*"]
}
```

**Step 2: Create long-lived objects at module scope.** API clients, connection pools, caches and configuration are created once, outside the server factory described in step 4. The factory closes over them and therefore stays cheap to run.

**Step 3: Write one helper for the upstream API.** The upstream API is the service the server wraps. Its client lives at module scope in a single `apiRequest` helper that all tools call. Node 20+ includes `fetch`, which the helper uses. Anything the API demands, whether an API key sent as an `Authorization: Bearer` header, a `User-Agent` or a version header, is sent from this one place.

**Step 4: Write the factory.** `createServer()` constructs a fresh `McpServer` and registers every tool, resource and prompt on it. Registrations belong inside this function and never on a shared instance defined elsewhere.

**Step 5: Hand the factory to a transport.** Pass the function itself, as in `serveStdio(createServer)`. Your own code does not call `createServer()`; the transport entry points do.